**Q: When crm-autopilot does one of its scheduled runs, what actually happens, step by step?**

A standing-mode run (the scheduled sweep in the crm-autopilot skill of Anthropic's small-business plugin) has seven steps:

1. Pull everything since the last run: sent and received mail with external contacts, completed calendar events, and new call transcripts.
2. Resolve each item to a contact and a deal.
3. Log the activity.
4. Extract structured fields and propose updates.
5. Find deals that have gone quiet and draft the next touch.
6. Refresh the next-step queue.
7. Report what needs the owner.

Note the difference between steps 3 and 4: activity is logged during the run, while field updates are proposed to the owner.